To get a client review ready, Claude can draw on an advisory firm's meeting notes, its portfolio reporting, its custodian and its customer relationship management system, or CRM. Meeting prep of this kind is one of the ready-made workflows in the Anthropic offering that connects Claude to a firm's existing tools, which is called Claude for Financial Advisors.